**Got a 400 on this workspace update for our batch group. Did the first line at least go through?**

```json
{ "limits": [
  { "type": "requests_per_minute", "value": 100 },
  { "type": "enqueued_batch_requests", "value": 1000 }
] }
```

Neither line was applied. `enqueued_batch_requests` shows up in the list endpoints of Claude's Rate Limits API, but it's one of the limiter types you can read and can't set. Sending it to the Set Workspace Rate Limits endpoint returns a 400 error.

The endpoint validates the entire request before changing anything, so that single invalid entry also blocked the valid `requests_per_minute` change. Remove the read-only entry and send the request again. For a `batch` group, `requests_per_minute` is the only type you can set.